During long sessions, a screenplay-revision agent checks in with a second model several times. The developer wants those repeated check-ins to reuse earlier prompt content, and she is hunting for the setting that enables it.

No such setting exists, because in Claude Managed Agents (beta) prompt caching on the advisor's side is automatic. The advisor is the model that the session's primary thread consults mid-turn, and its configuration has exactly two fields, `type` and `model`. Unlike the Messages API advisor server tool (`advisor_20260301`), it has no `caching`, `max_uses` or `max_tokens` field. In Python:

```python
agent = client.beta.agents.create(
    name="Script editor",
    model="claude-sonnet-5-6",
    system="You revise screenplays scene by scene.",
    multiagent={
        "type": "multiagent_20261001",
        "advisor": {"type": "enabled", "model": "claude-opus-5-6"},
        "subagents": {"type": "disabled"},
        "workflows": {"type": "disabled"},
    },
)
```

Subagents and workflows default to on; they are disabled here because this agent works alone.